**Where do I start a fine-tuning job for Claude?**

*I assumed that I could fine-tune on whichever platform I already use to call Claude. Right?*

That assumption is mistaken. Amazon Bedrock is currently the only route for fine-tuning Claude, which means retraining the model on your own curated dataset to adjust its weights and parameters. If fine-tuning is part of your plan, for example to adapt Claude to your legal summarization standards, that work has to go through Amazon Bedrock. AWS published a launch blog post with additional details, about fine-tuning Claude 3 Haiku in Amazon Bedrock: https://aws.amazon.com/blogs/machine-learning/fine-tune-anthropics-claude-3-haiku-in-amazon-bedrock-to-boost-model-accuracy-and-quality/.